**Lab notebook: preparing an eval runner before a model migration**

Context: a report-drafting service built on Claude is moving to a new model. The eval needs a runner, a plain Python script that sends each test case through the service and records results.

**Monday.** Read the service's entry point, the endpoint that turns a request into a draft, before writing code. The aim was five answers: which model, which provider, what system prompt, which tools, and what the output looks like (text, JSON, a tool trajectory or a file). The output is a file. The provider is Claude Platform on AWS, not the first-party Anthropic API as I had assumed.

**Tuesday.** That finding changes my plan for the judge, the model call that grades drafts. Client classes and model-ID formats depend on the provider: first-party Anthropic API, Claude Platform on AWS, Amazon Bedrock, Vertex AI or Foundry. All runner code, the judge included, will use the class and ID format for Claude Platform on AWS.

**Wednesday.** The endpoint is a streaming wrapper, and `model`, `usage` and `stop_reason` never reach the caller. A report lacking those cannot derive cost or flag truncation. Proposed adding the three fields to the wrapper's final event, a small additive change, so they can be logged per case.

**Thursday.** Kept the eval health checklist open while building, treating each item as something the runner, grader and case set satisfy by default. It spans task design, harness design, metrics hygiene, grader design, and whether the eval can detect the change we care about. It would also verify an existing eval, had we inherited one. One more run against this build is due before the first full paid pass.